The message queue at a food delivery company sometimes hands the same event to a worker twice. One worker registers newly created cost codes in claude.ai, and its developer is about to add a database table to block duplicates.

The table isn't needed. With project tags in Claude Enterprise (Admin API, beta), adding a value to a tag key's list of allowed values is safe to repeat: if the value is already there, it comes back unchanged. The call in the Python SDK is `client.beta.organization.apps.project_tag_keys.values.create`, and it returns a `project_tag_value` object:

```json
{
  "type": "project_tag_value",
  "project_tag_key_id": "tkey_011CApj74oBi3YEPAowfXi4W",
  "value": "CC-4410",
  "created_at": "2026-12-01T17:15:42Z",
  "archived_at": null
}
```

The worker should still look at `archived_at`. A timestamp in that field means that the value is archived, so a successful response can describe an archived code.